The reviewer note is a block that the policy-starter skill, in Anthropic's ai-governance-legal plugin, places above the header of a draft AI usage policy, following the `## Outputs` section of the team's practice profile. It has five lines. Sources says whether web search was used or cites come from training knowledge. Read lists the practice profile and the number of published model policies. Flagged for your judgment counts `[review]` items and open questions. Currency gives the date since which developments were searched. Before relying says the document is a draft to bring to the approver and not distribute until adopted.